Order matters when a troubleshooting fix concludes that a Claude Enterprise MCP tunnel install holds the wrong domain or ID. The correction has its own steps, and they are meant to be taken one after another, from the edit through credentials to deployment. The reason lies with the setup component: it saved both values during its first run, and checking the domain is beyond what it can do. Research preview tunnels need at least release 3.0.0 before these steps are valid.